The setup phase of Pattern 4 (REST API + RTMS) in the Zoom plugin's guide "Retrieve Meeting Details and Subscribe to Events" consists of two steps. First, the developer configures a webhook subscription for the `meeting.rtms_started` event. Second, the developer deploys the bot infrastructure. RTMS is the real-time media and events channel that a bot connects to over a WebSocket, and both setup steps come before the runtime phase in which that connection is made.